A DevOps engineer has several places naming a model for Claude Code: a settings file, two environment variables and a launch flag. He can't tell which one decides. The order, from strongest to weakest, is:

1. The `--model` flag
2. The `ANTHROPIC_MODEL` environment variable
3. The `model` key in settings
4. The `ANTHROPIC_DEFAULT_MODEL` environment variable, used only when nothing else selects a model

The flag and `ANTHROPIC_MODEL` override the `model` key for one session, even when `model` comes from managed settings. They don't escape an `availableModels` allowlist, which limits the models you can name and still applies to the pick. To try another permitted model once, he should pass `--model`. For a lasting choice, the `model` key outranks `ANTHROPIC_DEFAULT_MODEL`.